**Worked example: a shop section goes into German**

Suppose an Etsy seller wants buyers abroad to read one section of the shop and has added Translate Listings for Etsy, a plugin from the Claude marketplace. The plugin translates the title, description and 13 tags of a listing, side by side in German, French, Spanish and other languages, for one listing or many, and it translates buyer messages too. It works through skills, which are named tasks with a description of when each is meant to be used.

The seller begins by asking where to start with translations. That question is one that choose-languages is meant for, along with questions about Etsy languages or selling abroad. The skill shows the languages that the shop has turned on and helps the seller choose a first one. In this example the choice is German.

Next the seller asks to translate the whole section. Several listings going into one language is the job of translate-many-listings, which uses the same words throughout the set and sends each listing after approval. The plugin's marketplace listing says the same of the plugin overall: the seller approves what goes to the shop.

Finally, the seller pastes an existing translation of another listing and asks whether it is good. The review-translation skill checks it for lost facts, wrong words, unnatural phrases and tags over 20 characters.